Linked billing on the Claude Platform (beta) is presented by Anthropic as a more secure alternative to sharing API keys. According to Anthropic, paying for Claude API usage on a third-party platform usually means giving that platform an API key. A key works like a password: anyone who holds it can make requests billed to the customer, which leaves the platform responsible for keeping it safe.